Automation tasks made up 49% of conversations on Claude.ai but 79% of conversations in Claude Code. Directive conversations, in which a task is completed directly, accounted for 43.8%, and feedback loop interactions, covering iterative development and debugging, accounted for 35.8%. Kashyap Coimbatore Murali quotes these figures in his Claude Code ROI guide and attributes them to Anthropic's research on software development impact (https://www.anthropic.com/research/impact-software-development).